The Bio-Research plugin's scvi-tools environment reference sets minimum versions for six packages. scvi-tools 1.0.0 is required for the current API. scanpy 1.9.0 has improvements to HVG (highly variable gene) selection, anndata 0.9.0 has improved MuData support, and torch 2.0.0 has performance improvements. Two minimums are tied to models: mudata 0.2.0 for MultiVI and scvelo 0.2.5 for veloVI. The reference advises pinning versions for reproducibility:

```bash
pip install \
    scvi-tools>=1.0.0 \
    scanpy>=1.9.0 \
    anndata>=0.9.0 \
    torch>=2.0.0
```